**Is a 401 or 405 from my MCP endpoint a problem for Claude?**

Getting a `401` or `405` back when you curl your MCP (Model Context Protocol) endpoint from a public network is an acceptable result while troubleshooting a Claude connector, since the goal of the test is only to see the server respond. The results that signal trouble are a timeout and "connection refused". The command to run, with your own hostname and path, is:

```bash
curl -i https://your-server.example.com/your-mcp-path
```

This test is the public reachability step of the Claude connector diagnostic checklist.